"No worse than today, within the noise" is the default quality requirement for a latency change that can alter a Claude API application's answers. It is judged on the project's eval, with allowance for normal run-to-run variation. The owner may choose to permit some quality loss. In that case a floor still applies: it is the number the owner gave, or the eval's passing score if the owner gave none.